The IT lead at a 60-person architecture firm has built a small tool that lets Claude read project files on staff laptops. She has been emailing the installer around, and people also add tools they find online, which she would like to stop.

Desktop extensions in the Claude desktop app cover both needs. A desktop extension is a local MCP (Model Context Protocol) server, packaged with MCPB (MCP Bundles), that runs on the user's device. On Team and Enterprise plans, an organization can upload its own desktop extensions and restrict which ones members are allowed to install. Once her tool is uploaded, staff install it from **Browse extensions** in the app instead of from an emailed file. The organization can also turn extensions off entirely, in which case **Extensions** disappears from members' settings.